**Keeping a role's starting effort in line with Anthropic's recommendation**

A Claude Enterprise organization that doesn't want to revisit a custom role's starting effort level each time Anthropic's recommendations change can let it update automatically. In the role's Models tab, open the effort level dropdown under Default model and select "Use Anthropic's recommended default effort." To name a level yourself, choose one from the same list instead. Expect the list to differ from model to model, and note that some models have no effort level settings.